What minimum iPhone app version should go on the setup checklist? A developer at a company that makes beehive-monitoring sensors has left that line blank. New hires there install Claude on their phones and often search earlier chats for calibration advice.

The number to write down is 1.260916. From that version of Claude for iOS onward, chat search terms stay out of the request URL. Earlier versions send them in the URL.

This matters for the company because it runs Claude Enterprise with a customer-managed encryption key (CMEK), a key the organization supplies to encrypt data such as chat content. Terms carried in a request URL might be recorded in logs outside that key. The checklist line can read "Claude for iOS 1.260916 or later." That line covers chat search, while name lookups, such as the search panel in the side menu, send typed terms in the URL as a separate case.